**Q: Tutorials about Claude Code use words that I can't match to the docs. Is there a translation from old terms to new ones?**

Several Claude Code terms were deprecated or renamed. The old ones persist in older docs, blog posts and community content, but search the Claude Code docs with the current names:

- Headless mode is non-interactive mode (same `-p` flag).
- Web session is cloud session.
- Custom commands are skills (`.claude/commands/` files still work).
- Slash commands are commands.
- Routines are cloud scheduled tasks (`/routines` aliases `/schedule`).
- Extra usage is usage credits (`/usage-credits`).
- The `Task` tool that started subagents is the Agent tool (`Task(...)` in settings and agent definitions still works).

"Claude Code on the web" now means only the browser surface at claude.ai/code, not every cloud session.